What should an admin tell colleagues after a rollout? Open any email in Outlook, find and select the Claude button, and sign in using your Claude credentials. Those steps are how team members start with Claude for Outlook following an organization deployment. It does not matter which email they open, though the button's location depends on their Outlook client.